After a week of trial runs, an astronomy club trusts its observing-guide agent and wants the current job to finish with no spending ceiling at all. The developer considers typing in an absurdly large limit.

Claude Managed Agents (beta) has a direct way: update the session with a null budget. In Python:

```python
unbudgeted_session = client.beta.sessions.update(session.id, budget=None)
print(unbudgeted_session.budget)  # None
```

The equivalents are `"budget": null` in JSON, `budget: null` in TypeScript, `budget: nil` in Ruby, `Budget = null` in C# and `--budget null` on the CLI. Work that the budget had paused resumes, and the `session.updated` event that results carries `budget` set to `null`.

The step is permanent for that session, which cannot be given another budget later. If the club might want a ceiling again, it should change the cap to a higher amount.